A generous personal cap does not let a Claude Enterprise user spend beyond what the organization as a whole allows, and a high organization cap does not override a tight personal one. The lower of the two always binds. These caps are the individual and organization spend limits: the first applies to a particular user, while the second covers total usage by everyone in the organization. They exist on both self-serve and sales-assisted plans.